# Worked example: artifact settings in Claude Desktop's JSON configuration

An administrator deploys Claude Desktop without MDM and wants to allow Artifacts and Design but not Slides. The relevant keys entered the configuration reference in v7.37095.0 (2026-11-24), all four marked Beta. JSON is the format for non-MDM users and for Bootstrap remote configuration, so each MDM key name has to be translated to its JSON path.

| MDM key | Type | Meaning | JSON path |
| - | - | - | - |
| `artifactsEnabled` | `boolean` | Allow Artifacts | `artifacts.enabled` |
| `artifactsDesignSystemPlugins` | `string[]` | Design systems | `artifacts.designSystemPlugins` |
| `artifactsDesignEnabled` | `boolean` | Allow Design | `artifacts.design.enabled` |
| `artifactsSlidesEnabled` | `boolean` | Allow Slides | `artifacts.slides.enabled` |

The result, with a placeholder in the string array:

```json
{
  "artifacts": {
    "enabled": true,
    "designSystemPlugins": ["<string>"],
    "design": {
      "enabled": true
    },
    "slides": {
      "enabled": false
    }
  }
}
```

Design and Slides are nested objects that each hold their own `enabled` field, while `designSystemPlugins` sits directly under `artifacts`.

Next comes the version check. Some devices in this fleet run a build older than v7.37095.0, which is not necessarily a problem. Versions from 4.16336.0 already read `artifactsEnabled`, `artifactsDesignEnabled` and `artifactsSlidesEnabled`. The design system list needs a later build, because `artifactsDesignSystemPlugins` is read from 5.11492.0 onward.

Finally, the administrator records which settings carry the Beta label. The four artifact keys had it in v7.37095.0. Labels can change between releases: `skillScanningEnabled` stopped being marked Beta in v18.19841.1 (2026-12-01), and its default stayed the same.